# Worked Example: Handling Content Block Deltas in the Claude Beta Messages API

A developer is writing a handler for content block deltas from the Claude API's beta Messages endpoint. The type to handle is `BetaRawContentBlockDelta`, a union with six members: `BetaTextDelta`, `BetaInputJSONDelta`, `BetaCitationsDelta`, `BetaThinkingDelta`, `BetaSignatureDelta` and `BetaCompactionContentBlockDelta`.

The developer begins with three of the six. Each carries a `type` value and a payload field:

- `BetaTextDelta` uses `type: "text_delta"` and puts a string in `text`.
- `BetaInputJSONDelta` uses `type: "input_json_delta"` and puts a string in `partial_json`.
- `BetaCitationsDelta` uses `type: "citations_delta"` and carries a `citation`.

With each delta parsed into a Python dictionary, the first version branches on `type`:

```python
def payload(delta):
    if delta["type"] == "text_delta":
        return delta["text"]
    if delta["type"] == "input_json_delta":
        return delta["partial_json"]
    if delta["type"] == "citations_delta":
        return delta["citation"]
    return None
```

Calling the function on `{"type": "text_delta", "text": "Hello"}` returns the string `Hello`. The last line matters because the union has three further members, the thinking, signature and compaction deltas, which this version does not yet process.

Code that inspects how a response stopped needs a fallback branch for the same reason. `BetaStopReason` has ten possible values, among them `"end_turn"`, `"max_tokens"` and `"stop_sequence"`, so a handler covering those three leaves seven unhandled. `BetaStopDetails` is likewise a union of ten types, which include `BetaRefusalStopDetails`, `BetaPauseStopDetails` and `BetaMaxTokensStopDetails`.